# Code review: a Claude Code launch script for a gateway model

The gateway model in this change has a real context window of 400,000 tokens, and Claude Code doesn't recognize its ID.

```bash
export CLAUDE_CODE_MAX_CONTEXT_TOKENS=400000
export CLAUDE_CODE_DISABLE_UNKNOWN_MODEL_WINDOW_ENFORCEMENT=1
claude --model 'my-gateway-opus[1m]'
```

**Line 3: the suffix contradicts line 1.** Appending `[1m]` tells Claude Code that a custom model has a 1M window. For an unrecognized ID containing `[1m]`, in any casing, a `CLAUDE_CODE_MAX_CONTEXT_TOKENS` value under 1M doesn't apply on its own. If the suffix has to stay, set `CLAUDE_CODE_DISABLE_1M_CONTEXT=1`. With 1M context off, the window is the same with or without the suffix, so the 400000 applies and proactive compaction is kept. Because 400K is above 200K, the warning that the 200K limit isn't enforced is expected.

**Line 2: this changes when compaction runs.** For an unrecognized ID, the variable makes Claude Code compact only after the API rejects the conversation with a too-long error that Claude Code recognizes. If the gateway rewrites that error into wording Claude Code doesn't recognize, the recovery never runs. Remove the line if you want proactive compaction.

Suggested version:

```bash
export CLAUDE_CODE_MAX_CONTEXT_TOKENS=400000
export CLAUDE_CODE_DISABLE_1M_CONTEXT=1
claude --model 'my-gateway-opus[1m]'
```

**A caution for later renames.** An ID that contains a Claude model name Claude Code knows, such as `anthropic/claude-opus-4-8`, `us.anthropic.claude-…-v1:0` or `claude-sonnet-4-5@20250929`, resolves to that model. `claude-opus-4-8[1m]` resolves to Opus 4.8 even with `CLAUDE_CODE_DISABLE_1M_CONTEXT` set. For recognized IDs, the declared window takes effect only with `DISABLE_COMPACT`, which disables all compaction.